A backend engineer runs a small tool server on her company's internal network and wants Claude to call it. She would like to try the idea on her laptop first. The server speaks the Model Context Protocol (MCP).

The `/create-docker-mcp-tunnel [deployment-dir]` command fits this case. It belongs to the mcp-tunnels plugin in the anthropics/claude-plugins-official repository on GitHub. The command drives the MCP tunnels quickstart end to end, from nothing installed for the tunnel to Claude calling a private MCP server through an Anthropic-operated tunnel. It uses Docker Compose with manually supplied credentials, which the command describes as the shortest path for local testing.

She can pass a directory for the deployment files or leave it out:

```
/create-docker-mcp-tunnel [deployment-dir]
```

Without a path, the deployment directory defaults to `./mcp-tunnel`.